A practice lead at a consultancy has watched an AI tool handle hard technical analysis and wonders whether it could also take on the tedious chores her team avoids, such as drafting proposals. Ussama Baggili, the PwC partner who leads legacy and mainframe modernization, reached the same question. He had been using Claude Code to analyze clients' legacy code, work he says went from six weeks to about two and a half days. In a customer Q&A with Anthropic, he recalled asking himself: "If it can do this, can it also produce all this daunting work that we don't care to do?" He and his team then started systemizing PwC's proposals and offerings with Claude skills and Claude plugins, packaging them into a repeatable way of working.